A karaoke bar's song-catalog script quits the moment its agent goes quiet, though the import job it asked for is still running. The developer had treated every idle event as "done."

In Claude Managed Agents (beta, header `managed-agents-2026-04-01`), idle doesn't always mean finished. A `session.status_idle` event carries a stop reason, and `requires_action` means a call is waiting on the client, such as a custom tool call that has no result yet. The turn isn't over at that point. A client for async tools, which let a slow custom tool run in the background while the conversation goes on, stays in its event loop there. In the Python SDK:

```python
case "session.status_idle":
    if event.stop_reason.type != "requires_action":
        break
```

At `requires_action` the condition is false, so the loop keeps reading events. This rule assumes one tool call, no budget and no other call that waits on the client.